If the charts, graphics or images in a PDF matter to the question being asked, the upload to Claude needs to be no longer than 100 pages. Up to that length, visual elements are analyzed together with the text. From page count 101 through 1000, only the text gets processed, so the charts in a 250-page report would go unanalyzed by Claude.